Three prompts ago, the mobile game was in good shape. Since then Imani, who builds it on weekends, has steered Claude Code toward a new collision system, and she now regrets the detour. She is thinking of quitting, starting over and retyping everything she said earlier in the evening.

Claude Code can go back within the same session, meaning the current run of `claude` from launch to exit. Imani presses Esc twice (Esc, Esc), which opens the rewind/checkpoint menu. From that menu she rolls back to an earlier point, before the detour began. Pressing Esc only once does something different: it interrupts Claude while it is responding. The `/rewind` command covers the same need by rolling the conversation, the code or both back to an earlier checkpoint. Terminals and IDEs vary slightly in their shortcuts, and `?` shows hers.